An unattended agent job on Claude Platform on AWS can stall partway through if nobody has interacted with it for long enough. The threshold is 6 hours without user events. At that point the Claude Managed Agents session must be reauthenticated before it goes on, and the fix is to send the session a user-role event; any event of that kind works. This behavior, specific to Claude Platform on AWS when set against first-party Claude Managed Agents, is called autonomous-session reauthentication.